**Chatbot Quickstart (zoom/chatbot-nodejs-quickstart)**

Chatbot Quickstart is Zoom's official tutorial for building a Zoom Team Chat chatbot, hosted at github.com/zoom/chatbot-nodejs-quickstart. The build-zoom-team-chat-app skill, which belongs to the partner-built Zoom plugin in Anthropic's knowledge-work-plugins GitHub repository, puts it first in its table of sample applications and describes it as "Official tutorial (recommended start)". Of the five samples in that table, it is the one marked as the place to begin.